An IT administrator at a mid-sized publisher is rolling Claude out to editorial, sales and finance. Each group should get different tools, the budget has a ceiling, and she would like activity to show up in the monitoring system her team already watches.

Anthropic's Claude product overview lists administrative tools for Team and Enterprise plans that cover these points. Admins set access by team, manage spend limits and control tool permissions by department. She can give editorial one set of tool permissions and finance another, and use spend limits to manage the budget.

For monitoring, activity streams to the organization's SIEM (security information and event management system) through OpenTelemetry. These tools are listed for Team and Enterprise, so the publisher's plan is the first thing for her to confirm.